**I've been an MCP Member for six months. Does that make me a Maintainer?**

*I assumed the promotion was mostly about time served.*

Six months as a Member is only the minimum. Maintainers are the stewards who take operational responsibility for an area of the Model Context Protocol (MCP), and SEP-2148 (the Contributor Ladder, created 2026-01-15) wants those months filled with sustained, high-quality contributions. You also need to have shown leadership in working groups or significant initiatives, and an ability to represent MCP's interests above those of your employer or organization. Candidates must deeply understand the MCP vision, roadmap and design principles, and grasp how their area affects real-world AI integration and model interaction patterns. Security and governance onboarding has to be completed too.